# Briefing: Access to MES, Historian, Quality and PLM Systems

**Subject:** what `known-systems.md`, a reference file of the `custom-connector` skill in the Claude for Manufacturing plugin, expects beyond the ERP. Tier numbers refer to rungs on the skill's access ladder.

**Baseline.** According to the file, a large share of what runs in mid-market plants is on-prem and a decade old, with a SQL database but no API at all. This is treated as the normal case rather than a failure, and Tier 4 or Tier 7 answers it. Among ERPs, Global Shop, JobBoss and E2 are rated 4 or 7: they are typically on-prem SQL, where export is often the pragmatic answer.

**MES.** Plants run Tulip, Plex MES, Aegis and Critical Manufacturing, along with a great deal of homegrown software. The cloud products have APIs, and Tulip is rated Tier 3. Homegrown usually means a database or an export and is rated 4 or 7, with the customer's own developer as the only reliable source of truth.

**Historian/SCADA.** The listed products are AVEVA/OSIsoft PI, Ignition, Wonderware and Kepware, which are usually on-prem and firewalled. PI is "3 in theory, 7 in practice": the PI Web API exists, but the historian usually has no external route. Ignition is 3 or 4, by its web API or by direct SQL against its database.

**Quality/QMS.** ETQ, MasterControl, Greenlight Guru and IQS are mostly REST, and ETQ and MasterControl are Tier 3.

**PLM.** Access to Windchill, Teamcenter, Arena and Autodesk Vault varies widely, and Vault is on-prem. Windchill and Teamcenter, rated 3 or 4, are heavy enterprise PLM that must be scoped tightly, or the work becomes its own engagement.